A finance analyst opened an export of per-skill costs and saw 1250 beside a skill used on one quiet day. She read it as $1,250 and flagged it to her director.

The export came from the Claude API's beta Get Skill Usage endpoint, `GET /v1/organizations/analytics/skills`, which Claude Enterprise organizations call with a `read:analytics` API key. Its two monetary fields, `estimated_overage_spend` and `attributed_list_price`, are decimal strings in the minor unit of `currency`, which means cents for USD. An excerpt of such a row:

```json
{
  "currency": "USD",
  "estimated_overage_spend": "1250"
}
```

That value is $12.50. Fractional cents are possible in `estimated_overage_spend`, so import scripts should parse it as a decimal, not an integer. The `currency` field is an uppercase ISO-4217 code. It is always "USD" when either amount is populated and null when both amounts are null.